**Q: I bumped the Anthropic C# SDK to 13.25.0 and now one of our internal libraries throws `MissingMethodException` when it touches a beta message. We changed no code. What broke?**

That library most likely reads `StopDetails` on a beta message and was built against an earlier SDK version. Release 13.25.0 (2026-12-22) changed `StopDetails` on beta messages to return `BetaStopDetails`, a union, meaning a value that can be one of several types. Any library built against an earlier version that reads the property has to be rebuilt, or it throws `MissingMethodException`.

While rebuilding, update the code to check the union's type before reading a refusal's fields. For example, this expression reads the category only when the value is a refusal:

```csharp
message.StopDetails?.TryPickRefusal(out var refusal) == true ? refusal.Category : null
```